**Q: Suppose my durable log already contains a custom tool call's ID, yet the Managed Agents session still seems to be waiting on it. Rerunning the tool feels like the cleanest fix. Is it?**

No. Once a call is in your stored record, the tool is never started again. You have two valid replies. If the output was saved, resend it. If it wasn't, send an error result stating that the outcome is unknown. In C#, the second case looks like this:

```csharp
await client.Beta.Sessions.Events.Send(session.ID, new()
{
    Events = [new BetaManagedAgentsUserCustomToolResultEventParams
    {
        CustomToolUseID = call.ID,
        Content = [new BetaManagedAgentsTextBlock { Text = $"{call.Name}: the outcome is unknown." }],
        IsError = true,
    }],
});
```

The agent reads that text, and the tool has still been started only once.